**Why does the advice about cache keep-alive requests change depending on which Claude model I run?**

Because a keep-alive request costs little more than one prompt cache read, and read prices vary by model. As a multiple of the input price:

| Model | Cache read |
| --- | --- |
| Claude Fable 5.1, Claude Fable 5.2 | 0.025x |
| Claude Opus 5.5, Claude Sonnet 5.5 | 0.05x |
| Claude Haiku 5.5 | 0.1x (standard) |

The cheaper the read, the more readily keeping the 5-minute cache warm pays off against the 1-hour duration. On Haiku 5.5, list prices make each keep-alive twice as costly relative to input price as on Opus 5.5 and Sonnet 5.5, so Haiku 5.5 follows the any-model duration rules.